**Declaring the `tools` capability when an MCP App view connects**

For an MCP App view (a rendered instance of the app's UI in Claude) to declare the `tools` capability at connection time, its schema-library tool registration has to happen first. The script creates the `App` object, registers its app tools, and only afterward runs `app.connect()`. App tools are the actions Claude can take in the open app, where the organization and conversation support them. The MCP Apps SDK call that belongs ahead of `app.connect()` is `app.registerTool`.